# The permission set behind in-app AWS sign-in in Claude Desktop on 3P

Claude Desktop on 3P can run Claude models on Amazon Bedrock while users sign in through AWS IAM Identity Center inside the app, with no AWS CLI on the device. Four keys describe this in-app AWS sign-in: `inferenceBedrockSsoStartUrl`, `inferenceBedrockSsoRegion`, `inferenceBedrockSsoAccountId` and `inferenceBedrockSsoRoleName`.

The last of these, labeled **AWS SSO role name**, is a string available since version 1.6259.0. Its value is the name of an IAM Identity Center permission set, such as `BedrockInference`, that lets users run Claude in the account given by `inferenceBedrockSsoAccountId`.

## What the permission set must allow

| Service | Required permissions |
| - | - |
| Bedrock | `bedrock:InvokeModel*` |
| Claude Platform on AWS | `aws-external-anthropic:CreateInference`, `sts:GetWebIdentityToken`, `sts:TagGetWebIdentityToken` |

## Code sessions on remote hosts

A Code session over SSH to a Linux or macOS host signs in with one of the host's own AWS profiles, and that profile uses the same account and role as the app's configuration. Every user creates such a profile on the host:

```bash
aws configure sso --use-device-code
```

This command works without a browser on the host.

## When the value needs approval

`inferenceBedrockSsoRoleName` is a consent-required key. If a bootstrap server (a server that delivers configuration values to the app) supplies the role name, the value takes effect only once the user approves it. The exception is a bootstrap server whose address was set by machine-scoped device management, and the `trustBootstrapDelivery` key overrides the default behavior. No approval is asked for a role name that comes from an MDM profile, the local configuration file or the Enterprise Admin Console.